**New to Claude Code here. Since the marketplace is called "official," I can assume Anthropic has verified whatever I install from it?**

That assumption isn't safe. The README of anthropics/claude-plugins-official, the repository that hosts the `claude-plugins-official` marketplace, carries this warning: "Make sure you trust a plugin before installing, updating, or using it." Anthropic says it does not control what MCP servers, files or other software are included in plugins. It also says it cannot verify that they will work as intended or that they won't change. Note that the warning names updating alongside installing and using. For more information about a particular plugin, the README directs you to that plugin's homepage.